**`session_name: email` in the Claude apps gateway**

`session_name: email` is a key in the `assume_role` block of an Amazon Bedrock upstream in the Claude apps gateway's `gateway.yaml`. With it set, the gateway signs each developer's model requests with a separate assumed-role session that carries that developer's email as its name, which gives per-developer AWS cost attribution. Without it, the gateway signs Bedrock requests with one credential, and AWS sees every developer's requests under a single IAM principal. The gateway must run Claude Code v2.1.281 or later.

```yaml
assume_role:
  role_arn: arn:aws:iam::123456789012:role/claude-gateway-bedrock-user
  session_name: email
```